Sofia is taking her company's tracing backend offline for a weekend migration. She wants Claude to stop sending spans there, and she expects the missed ones to arrive on Monday.

The pause is available, but the backlog is not. In the Claude API, the backend is registered as a telemetry destination, an organization's OpenTelemetry export target. The beta endpoint `POST /v1/organizations/telemetry_destinations/{destination_id}` stops deliveries when `state` is set to the disabled type:

```json
{"state": {"type": "disabled"}}
```

Spans produced while the destination is disabled aren't delivered later, so this backend will have a gap for the weekend. A workspace's spans go to every enabled destination that covers it, so another enabled destination covering the same workspaces still receives them. If the destination was already disabled when Sofia sends the request, it keeps its existing `reason`.